Mei makes ceramic planters and stalls whenever Etsy asks her to name a product and fill in its search words. She has been guessing, and she would like to know where any suggested word comes from before she trusts it.

The write-title-and-tags skill in the SEO Optimize Listing for Etsy plugin, found in the Claude marketplace, writes or improves an Etsy listing title and its 13 tags. It uses MakeBox keyword data when the seller is signed in, and it shows the source of each keyword, which answers Mei's wish to see where a suggestion came from. The plugin includes the Makebox connector, which connects to `mcp.makebox.ai`.

The skill is meant for when a seller asks for a better title, new tags or keywords. Mei can add the plugin, sign in for MakeBox data, and ask for new tags for a planter.